**Who approves a user profile for Enterprise Frontier Safeguards?**

*We've got our whole-application user profile on Claude Platform and need it approved for Enterprise Frontier Safeguards. Who do I actually talk to? We're a small shop and I'm not sure we even have a contact at Anthropic.*

Your Anthropic account team is the place to go, both to request Enterprise Frontier Safeguards (EFS) approval for the user profile and to follow up on a request that is pending. Without an account team, contact the Anthropic sales team at https://claude.com/contact-sales. Once approval arrives, send test requests and confirm that new objects show up in your bucket before you route real traffic.